**Q: If a DPA lets the vendor bring in any sub-processor it likes without telling us, would Anthropic's compliance-check skill let that through?**

It would flag it. The compliance-check skill in Anthropic's legal plugin lists blanket sub-processor authorization without notification as a common issue in a Data Processing Agreement (DPA). The risk it names is loss of control over the processing chain, and its standard position is to require notification with a right to object.

Its checklist has four sub-processor items. Written authorization must be required, and it can be general or specific. If the authorization is general, changes must be notified with an opportunity to object. Sub-processors must be bound by the same obligations through a written agreement. The processor must remain liable for sub-processor performance. None of this constitutes legal advice, as the skill itself states.